The Get Connector Usage endpoint of the Claude API, `GET /v1/organizations/analytics/connectors`, reports an organization's usage metrics connector by connector for a given day. Results come back sorted by connector name and are paged with a cursor. Only organizations on a Claude Enterprise plan can use the endpoint, and the API key making the request must carry the `read:analytics` scope.

```
GET /v1/organizations/analytics/connectors?date=2026-06-10
```